**Q: Network engineer here. Which hosts do I allow in the perimeter firewall and proxy for web search in Claude Desktop on 3P?**

The answer depends on who runs the search in Claude Desktop on third-party (3P). Provider-side search needs nothing beyond the inference endpoint.

The built-in `websearch` server must reach the host of its search provider:

| Search provider | Host |
| - | - |
| Brave | `api.search.brave.com` |
| Tavily | `api.tavily.com` |
| Exa | `api.exa.ai` |
| Your own server | The host in `customUrl` |

Image search with Brave additionally needs `imgs.search.brave.com`. You can see these hosts listed in the **Egress** section of the in-app configuration window.